The model check is the first of two tests that the Claude API applies to a replayed `thinking` block under preserved thinking. It asks whether the model now serving the request reads blocks from the model that produced this one. Its entries are named `model_binding_mismatch`, and a conversation that has moved to a different Claude model can be expected to show them. Such entries are not billed. They are separate from the prefix check, the second test, which looks for changes in the conversation ahead of the block.